# Reference card: how third-party Claude Desktop deployments treat faulty settings

Two October 2026 releases of Claude Desktop changed the result of a mistake in a third-party (3P) deployment's configuration or hooks.

| Fault | Before | After | Version |
|---|---|---|---|
| Malformed `toolPolicy` in a `managedMcpServers` entry | Entry dropped | Entry kept, with that tool or every tool blocked; configuration error reported | v2.37337.1 (2026-10-13) |
| Unreadable `sshTransport` (beta) value, any platform | Default engine | Counts as `builtin` | v2.37337.1 |
| Failed `PreToolUse` hook under the conditions below | Not covered by this blocking rule | Tool call blocked | v2.42304.0 (2026-10-15) |

## The hook case

A `PreToolUse` hook runs ahead of a tool call. The breaking change in v2.42304.0 applied when two conditions held: the Windows computer had no Git for Windows, and the hook set none of `shell`, `args`, or `onFailure`. PowerShell runs such a hook, so a Bash command can fail in it, and a hook that matches all tools can stop every call. Plugin hooks counted, as did hooks in Claude Code's `managed-settings.json` or the Windows policy registry value, including any that other software adds.

One remedy is to install Git for Windows in its default location and then quit and reopen Claude. The other is to rewrite the hook with its program in `command` and its arguments in `args`. A hook whose failure should still stop the call needs this line:

```json
"onFailure": "block"
```

## A prompt that is not a fault

After v2.37337.1, OAuth-protected MCP connectors on 3P deployments asked users to sign in again once. That request was expected, and it recurs whenever a connector's URL changes.